**Reviewing a branch against the default branch**

To check everything on the current branch that differs from the repository's default branch, there is no need to commit first or to name a base. Claude Code's ultrareview, a multi-agent cloud review in research preview, counts staged and uncommitted changes as part of that diff. From within a git repository, this default scope is what you get from the bare command:

```text
/code-review ultra
```